`client.beta().sessions()` has its own `delete` method in the Anthropic Java SDK, which takes a session ID and deletes that Claude Managed Agents (beta) session. It is distinct from the `delete` on `client.beta().environments()`, which takes an environment ID and works only if no sessions reference that environment.

```java
client.beta().sessions().delete(session.id());          // a session
client.beta().environments().delete(environment.id());  // an environment
```